# Worked example: from a memory store's name to the agent's directory

A team wants an agent to keep notes on support and billing questions. It declares a memory store with the Anthropic Terraform provider's `anthropic_beta_memory_store` resource. A memory store is a workspace-scoped, named container for agent memories.

```terraform
resource "anthropic_beta_memory_store" "example_beta_memory_store" {
  name        = "Support & Billing"
  description = "Notes on past support and billing questions, for the agent to read and extend."
}
```

**Checking the name.** `name` is the one argument that the resource requires. "Support & Billing" passes its rules, since it falls within 1 to 255 characters and contains no control characters. Another store in the workspace could already use this name without conflict, because names don't have to be unique there.

**Attaching the store.** The read-only `id` attribute holds the store's unique ID, which has the form `memstore_...`. That ID is what attaches the store to a session. Once attached via `resources[]`, the store is mounted as a directory with read and write access for the agent.

**Finding the directory.** The directory sits under `/mnt/memory/` and is based on `name`. The name is lowercased, giving `support & billing`. Each run of characters other than ASCII letters and digits then collapses into a single hyphen, so the space, ampersand and space become one hyphen: `support-billing`. The exact path is given by `mount_path` on the session's memory store resource.

**What the agent is told.** With the store attached, the `description` text goes into the agent's system prompt. It is free text of up to 1,024 characters about the store's contents, and the team wrote it for the agent as its reader.